Rather than making counsel describe their review triggers and escalation points, the goal is to extract them from documents already in use: a termination checklist, a severance template, an offer-letter template, or a review-trigger playbook. Team-level or department-level rules take priority as the starting point, so a shared playbook, escalation matrix or delegation-of-authority policy becomes the baseline, with individual overrides handled as a separate question. Anthropic's employment-legal plugin (claude-for-legal repository) gathers both sets of material in Part 2 of its cold-start interview.